**Q: Designing the escalation logic for a Claude executor-and-advisor agent. Who should decide when the frontier model gets consulted?**

Ideally a cheap signal that marks which cases are hard. Gating the consult well requires one, because asking the executor (the cheaper model running the loop) to recognize hard cases itself demands the very judgment it is missing.

Before building that logic, benchmark the simpler options: sweep effort on the executor model, and price the stronger model running alone. On Anthropic's coding benchmark, the flagship pairing landed about on the executor model's own effort curve, meaning the advisor bought roughly what more effort did. Add the advisor only if it beats those alternatives on your workload.